An on-call engineer at a bike-rental marketplace wants a cheat sheet for the times when an update to Claude's link to the pricing tools hangs without any visible crash.

For a stalled Helm rollout of an MCP tunnel in Claude Enterprise, four statuses of a new pod map to these actions:

- `CreateContainerConfigError`: check that `tunnel.connectTokenSecret` names a Secret that has a `connect-token` key.
- `Init:0/1`: if the server certificate's Secret or one of its keys is missing, run setup again or create `tunnel-tls` again.
- `Pending`: check that the cluster has room for the pod that a rollout adds.
- `Running` but not Ready: check two things, the tunnel client's connection and whether the tunnel is at capacity.

The sheet should also warn that old pods serve only until they restart, so the fix can't wait, and that research preview tunnels are covered only on release 3.0.0 or later.